**Restoring customer billing when a scope upgrade didn't complete**

To get Claude API requests billed to a customer flowing again, start with another approval that uses the new scopes, such as `billing:attribution offline_access` when you were adding `offline_access`. Unlinking is the fallback: an `invalid_grant` from this second code exchange means that you unlink the customer, who then links afresh. This procedure in Linked billing (beta on Claude Platform) is for a scope-change code exchange that failed with a 5xx response.